**I've always reached for `AnthropicVertex` on Google Cloud. We're now on the Anthropic managed offering, so do I keep using it?**

Switch clients. Claude Models on Google Cloud (Anthropic managed) is supported in TypeScript through `AnthropicGoogleCloud`, a client that is in beta. Install its package with:

```bash
npm install @anthropic-ai/google-cloud-sdk
```

To supply a workspace ID, either pass `workspaceId` to the `AnthropicGoogleCloud` constructor or set the environment variable `ANTHROPIC_GOOGLE_CLOUD_WORKSPACE_ID`. The class you've been using, `AnthropicVertex` from `@anthropic-ai/vertex-sdk`, belongs to the other offering, Claude Models on Google Cloud (Google managed). The quick way to remember the pairing is that Google managed goes with `vertex-sdk` and Anthropic managed goes with `google-cloud-sdk`.